**Archiving a tunnel in Go, where no delete exists**

Developers looking for a way to delete or update a tunnel in anthropic-sdk-go will find neither method on the beta Tunnels service. What the Anthropic Go SDK does provide is archiving: a POST to /v1/tunnels/{tunnel_id}/archive that responds with the tunnel as `*anthropic.BetaTunnel`. That operation is exposed as `client.Beta.Tunnels.Archive`, called with the tunnel's ID.

```go
client.Beta.Tunnels.Archive(ctx context.Context, tunnelID string, body anthropic.BetaTunnelArchiveParams) (*anthropic.BetaTunnel, error)
```